Identical system prompts do not guarantee that a Claude API warm-up call and the live requests after it share a prompt cache entry. Imagine that the `max_tokens: 0` warm-up omits any effort value while live calls send `output_config={"effort": "high"}` from Python. The warm-up can succeed, incur the cache-write charge and still go unread. The mismatch matters because two settings become part of the rendered prompt that the cache matches on: `thinking` and `effort`.